A customer drawing sometimes arrives as an image that carries no dimensional text. In that situation Claude is instructed to do two things: pull out whatever is visible, and flag the affected line so that a person reviews it. Both steps come under the principle that a drawing is something to read and never a basis for inference, which is set out in the customer-inquiry-intake skill of Anthropic's Claude for Manufacturing plugin.